**We've enabled HIPAA readiness for one product, and another team has an internal tool with no health data at all. Can both share our Claude API organization?**

No, the internal tool should go in a separate organization. The Claude API enforces HIPAA readiness for the organization as a whole, so the enforcement reaches every workload in it, including ones that never touch protected health information (PHI). Your non-HIPAA workload might therefore receive `400` errors. Keep the HIPAA-enabled organization for the product that needs it, and use a different organization for workloads that don't require HIPAA readiness.